**Same reminder, opposite outcomes: two workloads compared**

Anthropic tested one intervention for the advisor tool, the beta Messages API feature (header `advisor-tool-2026-03-01`) through which an executor model asks a stronger advisor model for guidance. The intervention, called a nudge, is a user message that your agent loop sends to remind an executor that it has not yet consulted the advisor. Sent at turn 2, it produced very different results.

| Workload | Habit without the nudge | Result with a turn-2 nudge |
| --- | --- | --- |
| Late consulters | First advisor call at turn 7 or later | Correlated with task performance 3 to 4 percentage points lower |
| Browse workload | Advisor called 86 percent of the time | More advisor use, task performance unchanged |

The first row shows the hazard of bad timing. A reminder can provoke a call before the executor has read the problem or collected context, and that premature consult can take the place of a better-timed one. Immediate compliance was common: 74 percent of nudged attempts on Sonnet executors called the advisor straight away.

The second row shows that frequent calling alone does not make the reminder harmful. That executor already used the advisor heavily, and the extra push cost nothing in performance.

For a new agent, the number to collect before adding any nudge is the turn at which the executor first calls the advisor. It determines `NUDGE_TURN`, the constant in your code (default 2) that names the assistant turn the reminder precedes. An executor that already calls reliably, typically starting at turn N, needs a value above N. A separate reason to delay applies to traffic that blends simple and complex tasks: consider 3, which lets two-turn tasks finish before the reminder is sent.